The writer-developer of a screenplay outlining tool for Mac wants to compare several Claude models on the same scene breakdown. Before building a model picker, he needs to know which ones he can offer through Apple's Foundation Models framework.

His route is Claude for Foundation Models, a Swift package in beta on the Claude API. It supports these models:

- Fable: `claude-fable-5-2`, `claude-fable-5-1`, `claude-fable-5`
- Mythos: `claude-mythos-5-2`, `claude-mythos-5-1`, `claude-mythos-5`, `claude-mythos-preview`
- Opus: `claude-opus-5-6`, `claude-opus-5-5`, `claude-opus-5`, `claude-opus-4-8`, `claude-opus-4-7`, `claude-opus-4-6`, `claude-opus-4-5-20251101`
- Sonnet: `claude-sonnet-5-6`, `claude-sonnet-5-5`, `claude-sonnet-5`, `claude-sonnet-4-6`
- Haiku: `claude-haiku-5-5`, `claude-haiku-4-5-20251001`

In Swift he selects a model with a `ClaudeModel` value, for example `.opus5_5`, passed as `name:` to `ClaudeLanguageModel`. `ClaudeModel` in Xcode shows which constants his package release includes.